An engineer on a contract-manufacturing quoting tool already knows each buyer's work email. He tries passing it along when sending buyers to approve paying for Claude usage, hoping to stop them from landing there under a personal login. The hint has no effect.

The page in question is the approval page for Linked billing, a beta feature of Claude Platform OAuth. An app has no way to pick the Claude account that it uses: the OpenID Connect parameters `login_hint` and `prompt=select_account` don't change it. The page takes the account signed in to the browser, displays it, and lets the person switch, for example from personal to work. It can also ask someone already signed in to sign in again. The engineer's practical option is a note telling buyers to check the displayed account.